**Q: Why does the Claude API list both an "ID" and an "alias" for `claude-sonnet-5-6` when the two strings are identical?**

The distinction only matters for older models. Before the 4.6 generation, a Claude model has a dated ID, and its Claude API alias is a convenience pointer that resolves to that dated ID. From the 4.6 generation on, IDs carry no date, and the alias simply repeats the ID. That is why Claude Sonnet 5.6 shows `claude-sonnet-5-6` in both places, and Claude Opus 5.6 shows `claude-opus-5-6` in both.

A missing date doesn't make an ID a pointer to something else. Every Claude model ID is a pinned snapshot, and that includes the dateless ones.